**What the Claude for Government service records about Claude Desktop setups**

The Claude for Government service records three things about each user's Claude Desktop installation: the app version, the operating system, and the installer type. It logs counts of these per organization, which lets Anthropic see which organizations an update could affect. The service additionally counts configuration profile settings that the app reports, by name only; their values are not part of the count.